While reading through a background helper's work in Claude Code, a security researcher named Hana starts typing and stops. She isn't sure whether her words will reach the helper on screen or the conversation she left behind.

The destination depends on what she types. With a fork's or subagent's transcript open (a fork is a subagent that inherits the conversation so far), Claude Code routes input this way:

- Follow-up messages go to the agent whose transcript is open.
- Skills also go to that agent.
- `/btw` answers from the open transcript on Claude Code v2.1.314 or later.
- Other built-in commands go to the main conversation.

Hana can therefore type a correction or invoke a skill and know that the viewed agent receives it. Some built-in commands carry safeguards in this view: `/compact`, `/clear`, and `/rewind` ask for confirmation, while `/model` and `/fast` don't run there.